**Q: Can I change how a `/build-dashboard` dashboard looks? I'd love a dark version, or our company colors.**

You can ask for either one. The tips for the `/build-dashboard` command, which comes with the data plugin in Anthropic's knowledge-work-plugins repository and generates interactive HTML dashboards, name two styles you can request: "dark mode" and "presentation mode". They also say you can request a specific color scheme to match your brand. The command takes a description of the dashboard you want, optionally followed by a data source:

```
/build-dashboard <description of dashboard> [data source]
```